**Q: 401 from the Safety Cases list call. Bad key, or is the API not on for us?**

Suspect the key first. On Claude Platform, you test the beta Safety Cases API by setting `ANTHROPIC_ADMIN_KEY` to a Console Admin API key and listing Safety Cases. A 401, 403, or 404 from that call tells you that this key can't list them. Narrow it down in order:

1. Confirm that the request carried the whole key.
2. Create another Console Admin API key, put it in `ANTHROPIC_ADMIN_KEY`, and repeat the list request.
3. Read the new result. A 200, even with an empty list, means that the new key works. A 403 or 404 with the new key means that the Safety Cases API isn't available to your organization.

Afterward, delete any Console Admin API keys that you don't need.